Priya runs the monitoring stack at a logistics company. She keeps a hand-edited spreadsheet of which Claude workspaces go with each place her organization's telemetry is sent, and it is out of date again. Her internal tools are written in Rust.

The Anthropic Rust SDK can supply that list directly. A telemetry destination's workspaces are managed through a beta organization resource:

```rust
client.beta().organization().telemetry_destinations().workspaces()
```

It has three methods: `list`, `add` and `remove`. Priya needs `list(WorkspaceListParams)`, which calls `GET /v1/organizations/telemetry_destinations/{destination_id}/workspaces`. Awaiting it gives `Page<BetaTelemetryDestinationWorkspace>`, a page of the workspace entries for the destination named by `{destination_id}`. When the list shows something missing or stale, `add` and `remove` on the same resource change it.